**Q: If `input_transformations` has an entry in it, that means Claude's beta Messages API altered my request before the model saw it. Correct?**

Not always. Each entry of `input_transformations` is a `BetaInputTransformation`, and it records one of two situations. It can be a change the API made to the request's input before showing it to the model. It can also be a block that failed a binding check and was still shown to the model unchanged, in which case that block was not altered. The entry's `type` field says which situation applies. The union has two members, `BetaThinkingDroppedInputTransformation` and `BetaThinkingMismatchAllowedInputTransformation`, so read `type` on every entry before concluding that the input was modified.